Parameter errors can be reduced, and usage patterns demonstrated, by putting sample calls directly into a tool's definition; the Claude Platform calls these tool use examples. Finding tools dynamically in a large library, with no need to load every definition into the context window, is the job of tool search. Running a complex multi-tool workflow in code, so that intermediate results stay outside the context window, is programmatic tool calling. Anthropic graduated these features to general availability in February 2026.